An integration developer's export of Claude-made pages stops early because her loop quits at the first empty batch, and a colleague suggests decoding the long string at the end of the reply. Neither is right for List Code Artifacts in Anthropic's Compliance API. The example response shows `has_more: true` with an opaque `next_page` token. She passes that token unparsed as the `page` query parameter:

```bash
curl -G https://api.anthropic.com/v1/compliance/apps/code/artifacts \
    --data-urlencode 'page=cGFnZV90b2tlbl9leGFtcGxlXzE3MzQ1Njc4OTA=' \
    -H 'anthropic-version: 2026-10-21' \
    -H "Authorization: Bearer $ANTHROPIC_COMPLIANCE_API_KEY"
```

The token's format may change without notice. Pages can be short or empty while `next_page` is still set, so the loop ends only when `next_page` is absent. An Artifact published mid-export may land before the cursor and be omitted, so a point-in-time-complete export needs another enumeration after publishing quiets down.